**One response handler for a car-repair estimator**

Most of a car-repair estimator's backend already handles Claude's thinking output: it has code for the reasoning blocks, their summaries and signatures, and the cost report. One new job will call Claude Haiku 4.5 with a fixed reasoning allowance, and the developer has set aside a week for a second parser and a separate billing formula.

That week isn't needed. A fixed allowance means extended thinking, requested on the Messages API with `thinking={"type": "enabled", "budget_tokens": 4000}` in Python. Its thinking blocks, summaries, signatures and billing follow the same rules as all thinking on Claude, so the existing handling applies.

The distinctive part is on the request side, where the developer supplies a token budget of at least 1,024 and below `max_tokens`. The setting is deprecated and draws a 400 error from Claude 4.7 and later models.